`skills` is a TypeScript Agent SDK option, typed `string[] | 'all'`, that limits which skills the main agent has. The value `'all'` enables every discovered skill, and an array enables the skills it names. Names must be exact. From Agent SDK v0.3.221 onward, malformed names and wildcard-form names are rejected with an error before the Claude Code process starts. If the same call also passes `tools`, that list has to include `'Skill'`.

```typescript
const options = {
  skills: ["release-notes"],
  tools: ["Bash", "Skill"],
};
```